**Claude Tag and Claude Code transcripts age differently**

A transcript from Claude Tag has no default retention period, and neither does one from Cowork in the cloud. A transcript from Claude Code or Cowork running on a user's machine is stored for 6 years, or for the organization's custom conversation retention period in claude.ai when a finite one is set; zero data retention and HIPAA readiness change that handling. Anthropic's Compliance API names the first group remote session transcripts and the second group local session transcripts.